A business unit head at a travel company grumbles that his AI governance assistant will keep pointing him to counsel. He assumes this is boilerplate and asks why it can't just decide.

The cold-start interview of the ai-governance-legal plugin, from Anthropic's claude-for-legal repository, gives non-lawyer users its reasoning during setup. "This isn't a disclaimer," it says. It describes the behavior as the plugin knowing the difference between two things. One is what it is good at: research, organization and structure. The other is licensed legal judgment about the user's specific situation, "which a tool can't give you." The interview adds a cost argument of its own: "A few hours of a lawyer's time at the right moment is usually cheaper than the mistake." That is why non-lawyers get outputs framed as research for attorney review, with pauses before legally consequential steps.